Eight built-in tools are more than some agents need, and a bare `{ "type": "agent_toolset_20260401" }` in Claude Managed Agents enables all of them. To grant a chosen subset, reverse the default: set `"enabled": false` in `default_config`, then add one `configs` entry with `"enabled": true` for each tool you want. An agent that only looks through files could be set up like this, with the server evaluating each call under the `auto` permission policy:

```json
{
  "tools": [
    {
      "type": "agent_toolset_20260401",
      "default_config": { "enabled": false, "permission_policy": { "type": "auto" } },
      "configs": [
        { "name": "glob", "enabled": true },
        { "name": "grep", "enabled": true },
        { "name": "read", "enabled": true }
      ]
    }
  ]
}
```